**When I send a Claude Code session to the background, does the running MCP task go along with it?**

It can, on Claude Code v2.1.330 or later, when several things line up. You must not have made Claude wait for the result. The MCP task, a long job the server runs itself, must have been started in the current main conversation. And its server must be remote, with neither `headers` nor `headersHelper` in its configuration. When all of that holds, the task moves to the background session. To collect the output of a task that moved, attach to that background session and ask Claude for the result.